**Q: What standard should a helper script in an Agent Skill meet? Mine is undocumented and prints "failed" when anything goes wrong.**

Anthropic's checklist for Agent Skills has three items that apply here. Scripts should solve problems themselves rather than defer to Claude. Error handling should be explicit and helpful. Scripts should also have clear documentation.

A bare "failed" hands the diagnosis to Claude. Handle the failure cases in the script, and when it must stop, say exactly what went wrong:

```
Field 'signature_date' not found. Available fields: customer_name, order_total, signature_date_signed
```

For documentation, state what the script does and how to call it. For example, `fill_form.py` applies field values to a PDF:

```bash
python scripts/fill_form.py input.pdf fields.json output.pdf
```